**Background sessions and sandbox settings**

Background sessions in Claude Code read their settings from the folder they run in. That includes Bash sandbox settings, which control where Claude's shell commands can write files and which hosts they can reach, when those settings are kept in `.claude/settings.local.json`. Because that file applies to one project, the folder a background session runs in determines which copy it reads. Claude Code can ignore entries in the file, such as when managed settings set `allowManagedDomainsOnly` to `true`.